**Comparing the three Zocks tool groups**

Zocks, which connects Claude to financial advisors' client data, has eight tools named on its Claude marketplace listing. Sorting them by prefix, the first part of each identifier, gives three groups.

| Prefix | Count | Tool names |
|---|---|---|
| `contacts` | 2 | `contacts_search_contacts`, `contacts_get_contact_details` |
| `meetings` | 3 | `meetings_list_past_sessions`, `meetings_list_upcoming_sessions`, `meetings_get_transcript` |
| `ai_results` | 3 | `ai_results_list_results`, `ai_results_get_ai_result`, `ai_results_get_agent_result` |

After the prefix, every name carries one of three verbs: search, list or get. The groups differ in how they use them.

The contact group is the only one with a search verb, which appears in `contacts_search_contacts`. Its other tool, `contacts_get_contact_details`, uses get, and neither name contains list.

Among the meeting tools, list appears twice, once for past sessions and once for upcoming sessions. The single get tool in that group is `meetings_get_transcript`.

The AI results group reverses that ratio. It has one list tool, `ai_results_list_results`, and two get tools, whose names differ only in the kind of result they mention: `ai_results_get_ai_result` and `ai_results_get_agent_result`.

Counted across all eight Zocks tools, the names contain one search, three lists and four gets. Get is the only verb present in all three groups.